**Can a Slack channel's Claude memory be recovered after offboarding?**

A project ends, and an admin wants Claude's Slack configuration to stop covering the project's channel. One step on that path deletes the channel's memory along with its sessions, and it cannot be reversed if the project restarts a month later. That step is removing the channel from Claude Tag, Claude's teammate role in Slack. The warning applies to anyone planning channel changes with the Claude Tag API, which is in beta and limited to Claude Enterprise organizations.